Dynamic Options Based on Context is an advanced pattern in the interactive-commands reference of the plugin-dev plugin's command-development skill (anthropics/claude-plugins-official). The example Claude Code slash command first detects the project's state by running scripts inline with the bash execution syntax, an exclamation mark followed by a backticked command. It then asks questions through AskUserQuestion, the tool that presents options, adapted to what was detected.

```markdown
---
description: Context-aware questions
allowed-tools: AskUserQuestion, Bash, Read
---

Check existing configuration:
- Current language: !`detect-language.sh`
- Existing frameworks: !`detect-frameworks.sh`
- Available tools: !`check-tools.sh`
```